**Handling `stop_reason: tool_use` without a resumption token**

`stop_reason` with the value `tool_use`, on a response whose `stop_details` has no `available` token, calls for two steps under Resumable Messages (a Claude Platform beta in which a turn can span several responses). First, the client adds that response's `content` to the turn's `assistant` message. Second, it handles the client tools. The second step has to allow for earlier responses of the same turn, because they can contain tool calls as well.